**We read Anthropic's table of features that CMEK turns off or changes, and none of ours appear. Are we clear to go?**

That's a good sign, but it isn't proof. The list of features that customer-managed encryption keys (CMEK) turn off or change on Claude Platform is not exhaustive, so an absent row doesn't guarantee unchanged behavior. Review the list with your team before you set up CMEK. Then check release status: a beta or research preview feature that Anthropic doesn't list in its CMEK coverage for Claude Platform might not be covered by your key. Some pre-release features are named as covered, such as Claude Managed Agents memory stores (beta) and dreams (research preview), but you can't assume the same for unlisted ones.